For a privately held target, recent deals in its sub-sector or among its peers can still give a corporate development team valuation context, data permitting. S&P Global's tear-sheet skill (anthropics/financial-services) therefore keeps precedent transactions for private companies while leaving out the trading multiples comparison, which is shown only if the company is public. Both elements belong to Valuation Context in the Corporate Development tear sheet.